**`execution_identity` on Managed Agents agents**

`execution_identity` was added to Managed Agents agents in version 0.21.0 of the Anthropic TypeScript Vertex SDK, Anthropic's TypeScript package for Google Vertex. The release was dated 2026-10-14, and the change was an API feature. Version 0.21.0 had one other feature, native support for OpenTelemetry tracing in the client.